An integration that sends requests to `/v1/environments`, `/v1/agents` or `/v1/sessions` is using endpoints that share one retention profile. None of the three is HIPAA eligible. None qualifies for Zero Data Retention (ZDR) either, except in the case of the self-hosted service under Legacy ZDR, where the customer stores the data. That shared profile is the data handling status of Claude Managed Agents, Anthropic's beta agent harness.